A backend developer adds a "log this person out" button to the company's internal admin tool. The URL is right, the user ID is right, the API key is valid, and yet every click comes back with `400`. Her request sends only an authorization header.

The Claude API's Sign Out User endpoint is in beta, for Claude Enterprise organizations, and every request must include the header `anthropic-beta: admin-user-sign-out-2026-10-08`. A request without it returns `400`. Adding the header fixes this case:

```bash
curl https://api.anthropic.com/v1/organizations/users/$USER_ID/sign_out \
    -X POST \
    -H 'Content-Length: 0' \
    -H 'anthropic-version: 2026-10-21' \
    -H 'anthropic-beta: admin-user-sign-out-2026-10-08' \
    -H "Authorization: Bearer $ANTHROPIC_API_KEY"
```

If `400` persists, she should read `error.details.error_code` in the response body, since a beta that isn't enabled for the organization, or a member who cannot be signed out, also produces that status.